Regular expressions were Priya's first approach to a school timetable helper. She told Claude to write lines like "LOOKUP rooms", scanned its prose for them, and typed the answers back as conversation.

Tool use in the Claude Messages API replaces that convention with two block types, one for each direction. `tool_use` blocks hold Claude's calls, and the application reads them. `tool_result` blocks hold the answers, and the application formats them. Words meant for the teacher arrive separately, in `text` blocks.

Priya declares the lookup as a tool, here in Python:

```python
{
    "name": "list_free_rooms",
    "description": "List the classrooms that are free now.",
    "input_schema": {"type": "object", "properties": {}},
}
```

When a `tool_use` block asks for `list_free_rooms`, her code runs the query. It then builds a block with `"type": "tool_result"`, the call's ID in `tool_use_id`, and the room list in `content`.